# Pre-flight checklist: an `ant` CLI session for federation setup and organization webhooks

Use this list before a session on the Anthropic Admin API that registers a federation issuer and also works with `/v1/organizations/webhooks`, all on one credential.

**☐ The credential is an OAuth token.** Federation issuers, federation rules and service accounts reject API keys and require the `org:admin` scope. Creating, changing or deleting a telemetry destination carries the same requirement.

**☐ The token's workspace binding suits webhooks.** Binding does not confine an `org:admin` token on Admin API endpoints in general. Organization webhooks are the exception: a token bound to a workspace other than the Default Workspace cannot use them. They accept an Admin API key, or a token bound to the Default Workspace or to none. Since the issuer step rules out the key, an unbound token handles both tasks.

**☐ The login produces an unbound token.** Pick a new profile name, request `org:admin` and no other scope, and state the base URL.

```bash
ant profile list   # note the active profile, marked *
ant auth login --profile fed-setup --scope "org:admin" --base-url https://api.anthropic.com
unset ANTHROPIC_BASE_URL   # otherwise a proxy or gateway named there gets the admin token
export ANTHROPIC_AUTH_TOKEN=$(ant auth print-credentials --profile fed-setup --access-token)
unset ANTHROPIC_API_KEY
```

**☐ No API key competes with the token.** The last line matters because the SDK and the CLI prefer `ANTHROPIC_API_KEY` whenever both variables are set.

**☐ The check looks at variables, not header names.** An API key is valid in either `x-api-key` or `authorization: Bearer`, and SDK and CLI releases that send API version `2026-10-21` put it in the latter, where the token also travels.

**☐ Cleanup is planned.** Afterwards, unset `ANTHROPIC_AUTH_TOKEN`, reactivate the earlier profile with `ant profile activate`, and restore `ANTHROPIC_BASE_URL` if it was set.